**I thought `$.ui.log` wrote to Claude Code's debug log, but my mod's messages show up as dim lines in the transcript. What am I missing?**

The second argument. Called with only a message, `$.ui.log` adds a dim line to the transcript. To send the line to the debug log instead, pass `{ to: 'debug' }`:

```js
// Adds a dim line to the transcript
$.ui.log('message')

// Writes a line to the debug log
$.ui.log('message', { to: 'debug' })
```

To read what your mod writes there, start Claude Code from your shell with `--debug`, or with `--debug-file <path>` to choose the file. Your lines then sit in the same log as Claude Code's own entries about loaded modules, failed hooks and refused results.